### Passing Claude API failure details up from a Go HTTP handler

**Question.** My Go service wraps the Claude API, and when a call fails I only have a plain `error`. How do I get at the status and response behind it?

**Answer.** The Anthropic Go SDK puts those details in a typed error, `*anthropic.Error`. Declare a variable of that type and let `errors.As` fill it:

```go
if err != nil { // err from client.Messages.New()
	var apierr *anthropic.Error
	if errors.As(err, &apierr) {
		println(apierr.StatusCode, apierr.RequestID)
	}
}
```

When `errors.As` succeeds, the Claude API answered with a non-success status code. At that point `apierr` carries the `StatusCode`, the `*http.Request`, the `*http.Response`, the JSON of the error body and the `RequestID`. Errors that didn't come from the API have other types, so keep a fallback path for them.